`claude doctor` is a terminal command that prints Claude Code installation and settings diagnostics without starting a session. It is read-only, and it is the way to find invalid settings files from the shell.

```
claude doctor
```

It differs from `/doctor`, which runs inside a session as the full checkup, proposes fixes, and asks before it applies them.